Compliance Access Keys are created in claude.ai by the primary owner or an organization owner. This key type provides full access to the Compliance API. Full access means the Activity Feed, which records organization activity, plus chats, files, projects, sessions, users, organization metadata, and organization settings. A standalone Claude Console organization, one with no parent organization, cannot create this kind of key.